Employment counsel at a hotel group has a witness scheduled for questioning under oath next month and is unsure which subjects deserve the limited time. Her chart of the retaliation count shows three orange rows.

In the `/claim-chart` skill of Anthropic's claude-for-legal `litigation-legal` plugin, orange on a civil element chart marks the state `needs-discovery`, and the `_gaps` sheet lists each such row with what is still needed. The skill states that a `needs-discovery` cell often becomes a deposition topic, which is where it connects to the `litigation-legal:deposition-prep` skill. Her three orange rows are candidates for topics there.

The link also runs back the other way. According to the skill, new testimony fills cells after a deposition. A pin cite to testimony takes the form of deposition page:line, and the attorney verifies each cite against the source.